**I keep logging the response body hoping it explains why Anthropic refuses our SPIFFE token, and all it says is `Authentication failed`. Am I missing a field?**

You aren't. A failed Workload Identity Federation exchange can come back as an opaque `401` with type `authentication_error` and only that message. The deny reason is shown in the Claude Console, on the authentication history page at `platform.claude.com/keys/workload-identity?tab=history`.

With SPIRE, look at the issuer first. The most common SPIRE-side cause is that SPIRE Server's `jwt_issuer` setting differs from the URL you registered with Anthropic as the federation issuer. That setting populates the `iss` claim of each JWT-SVID (SPIRE's signed identity token), so decoding a token and comparing `iss` with the registered `issuer_url` exposes the mismatch.